**`deleted: true` on an actor and what `exclude_deleted_users` does with it**

`deleted: true` marks a user `actor` as deleted in Usage and Cost Analytics API (beta) rows. `exclude_deleted_users` drops exactly those rows: the ones whose `actor` is a user carrying that flag. Rows for other identities stay in the result, and so do rows with `actor: null`. The parameter, which also exists on the legacy Claude Enterprise per-user reports, is accepted here only when the request includes `group_by[]=actor`. Without that grouping, the response is a 400 error.